**`aud_tenant` and the other values that users pick**

`aud_tenant` is the tenant in a workload authorization grant, the JWT that a self-hosted Claude Managed Agents deployment trades for an access token. The deployment's users choose it, just as they create agents and choose the MCP server and scope. For that reason the authorization server makes every grant check on each request. It doesn't accept grants if it can't make a check, or if it or the MCP server serves several tenants; in those cases the deployment's operator first asks their Anthropic account team. Keycloak, set up by its dedicated guide, is the one exception for missing checks.